**Get chat messages (Compliance API)**

Get chat messages belongs to the Apps group of Anthropic's Compliance API and works on one chat at a time:

```
GET /v1/compliance/apps/chats/{claude_chat_id}/messages
```

For the chat named by `claude_chat_id`, it retrieves two things: the message history and the file metadata. It differs from List chats (`GET /v1/compliance/apps/chats`), which returns chat metadata with filtering.